**"Cannot Start Raw Recording"**

"Cannot Start Raw Recording" is a troubleshooting entry in the Zoom plugin's Linux reference for the Zoom Meeting SDK. The cause it names is a lack of recording permission. Three alternative fixes are given: wait for the host to grant recording permission, use a `recording_token` obtained from Zoom's Recording Token API in the config, or join as host using `onBehalfOf_Token`. Both keys appear in the reference's `config.txt` format, shown here with empty values:

```
recording_token: ""
onBehalfOf_Token: ""
```